Some OpenTelemetry settings in the Anthropic Go SDK describe a whole client, while one can describe a single request. The client-level choices are which tracer provider (the creator of spans) to use, which content mode the traces have, and whether OpenTelemetry is off. They go into `anthropic.NewClient` as `option.WithTracerProvider`, `option.WithOpenTelemetryTracesContentMode` and `option.WithoutOpenTelemetry`. A conversation ID can instead ride on one Claude API call through `option.WithOpenTelemetryConversationID`.

```go
// Configures the client.
client := anthropic.NewClient(option.WithTracerProvider(provider))

// Applies to this call.
message, err := client.Messages.New(ctx, params, option.WithOpenTelemetryConversationID("conv_42"))
```